Priya, a graphic designer, intends to feed her financial paperwork to Claude gradually: one brokerage statement tonight, a tax return when she finds it, the Social Security estimate sometime next week. She figures the analysis can grow piece by piece.

Handing over everything at once works better with Claude Opus 5.5. It synthesizes across the full document set before it builds anything, looking for interactions among tax returns, investment statements and Social Security estimates that cascade through one another. A more complete picture gives it more of those connections to find and produces a stronger analysis. So Priya collects her tax returns, account statements, benefit estimates and monthly expense breakdown first, then uploads them together with her question. She should still review the resulting strategies with a qualified financial professional before acting, because the output reflects what she supplied.